**I have `AWS_BEARER_TOKEN_BEDROCK` exported in my shell profile for other Bedrock work. OK to leave it there for Claude Managed Agents?**

No, unset it. Removing `AWS_BEARER_TOKEN_BEDROCK` is what lets the client sign your requests with your AWS credentials, which is how the Claude Managed Agents beta on Amazon Bedrock authenticates you.

That change is one of three environment steps. Sign requests with an IAM role's credentials, point `AWS_REGION` at a region where Claude Managed Agents is available, and clear the bearer token variable:

```bash
unset AWS_BEARER_TOKEN_BEDROCK
export AWS_REGION="<region>"
```

Replace `<region>` with a region that offers Claude Managed Agents before you run your program.